**Just clicked Connect on a new Claude Tag credential. How can I tell whether Claude can actually use it yet?**

Look at the connector's page, which opens after you click **Connect**. In its **Access from** table, the line under the new credential's name tells you its state. **On for all of Slack.** means the credential applies everywhere, in every workspace and channel. **Not assigned yet. Choose where Claude can use it.** means it is waiting for you, and Claude won't use it until you pick its places under **Assign access** on that page. The second message is what to expect when the service was already on the **Claude's connectors** tab before you added this credential there.